**Traffic that stays inside the container escapes the cloud firewall**

Rules enforced beyond the container's edge, whether a cloud firewall or a Kubernetes NetworkPolicy, can't see connections on loopback (`localhost`, `127.0.0.1`) within it. If those are your only rules, a page that Claude visits through the beta browser toolset in the Python or TypeScript SDK can contact anything listening on loopback. One such listener discloses the browser's open tabs together with each tab's controlling address: the DevTools port.